**`model` and `group_type` filters on Admin API rate limit reports**

`model` and `group_type` are the optional filters for rate limit reports in the Claude Admin API. The organization's report comes from `client.beta.organization.rate_limits.list()` in the Python SDK, and a single workspace's report comes from `client.beta.organization.workspaces.rate_limits.list()`, which takes the workspace ID. A `model` filter looks like `model="claude-opus-5-6"`. Both lists support pagination, so code should not assume one response holds everything.

```python
client.beta.organization.rate_limits.list()
client.beta.organization.rate_limits.list(model="claude-opus-5-6")
client.beta.organization.workspaces.rate_limits.list("wrkspc_...")
```